**Q: Three wishes for my Claude Code setup: load config from a file I choose, stop it attaching to my editor by itself, and wrap the shell commands it runs. Possible?**

All three were added in Claude Code 1.0.61 (July 25, 2025). The `--settings` flag loads settings from a JSON file. Setting `CLAUDE_CODE_AUTO_CONNECT_IDE=false` disables IDE auto-connection. `CLAUDE_CODE_SHELL_PREFIX` wraps the shell commands that Claude Code runs, covering both Claude's commands and the ones you provide yourself.

The first two can be combined in one launch:

```bash
CLAUDE_CODE_AUTO_CONNECT_IDE=false claude --settings my-settings.json
```

Here `my-settings.json` stands for your own file. Check `claude --version` first, since builds before 1.0.61 predate these options.